When one employee earns two different rates in a single week, the overtime premium needs one rate to be based on. The weighted average for the week fills that role, both for a raise or cut that lands mid-week and for parallel rates like shop versus field work. An owner who specifies a different method overrides the default, and the rates included are named for two-rate weeks. This handling appears in the overtime calculation edges of the payroll-prep skill in Anthropic's Small Business plugin.